**Two signals disagree: the Console shows Active for my EFS bucket, while gcloud finds nothing under `slab/`. Which one do I believe?**

Believe the listing. For a Cloud Storage bucket used as customer-owned storage with Enterprise Frontier Safeguards (EFS, in beta), the **Active** status can show before any objects arrive, so you shouldn't rely on it. The real check is to send test requests with no sensitive data to the workspace and list the folder where Sealed Safety Data lands:

```bash
gcloud storage ls gs://<bucket_name>/<organization_id>/safeguards-data/slab/
```

If the command still stops with "One or more URLs matched no objects.", contact your Anthropic account team, and send only test requests in the meantime.